The `creating-financial-models` skill, a custom Claude skill in Anthropic's claude-cookbooks repository, lists discounted cash flow (DCF) analysis as its first core capability. It builds complete DCF models with multiple growth scenarios and determines the weighted average cost of capital (WACC). Terminal value is calculated by two methods, perpetuity growth and exit multiple. The analysis generates both enterprise and equity valuations.